Structured metric definitions and prose about grading have separate places in a hillclimb eval's state file on Claude Platform. The definitions go in the required `metrics` array of `state.json`. A rubric written as free text in markdown goes in a single string at the top level, which an adapter may leave out. Under the v2 schema, the name of that optional string is `metrics_md`.